**I'm fairly new to managing engineers, and I'm buried in information and second-guessing my calls. What does the webinar "AI as an Engineering Leadership Multiplier" cover that relates to this?**

Two of the listed topics for this Oct 8, 2026 session on claude.com match those problems. The first deals with information load: using AI to rapidly synthesize complex technical, organizational, and business context into the key decisions, risks, and open questions that require attention. The second deals with decision quality. Here AI serves as a thought partner, used to pressure-test decisions, challenge assumptions, and surface alternatives. The featured speaker is Sudheer Anne, Head of Engineering, Capital at Stripe.